**An integer parser that chokes on spending figures**

Kwame's script crashes on the value `"12050.5"` because it expects whole cents. On another run, a heavy user briefly shows no spending at all.

He is reading `period_to_date_spend` from a `BetaSpendSummary`, the per-member row in `spend_summary` that the Claude API's beta organization API returns from Deny Spend Limit Increase Request. The field gives the member's spend so far in the current period. It is a non-negative decimal string in the minor unit of `currency`, which is cents for USD. Metered usage is not rounded to whole cents, so the string may have up to three decimal places, and `"12050.5"` equals $120.505.

The zero has a possible explanation too: the field reads `"0"` when the spend reading is temporarily unavailable. Kwame should parse the string as a decimal and not treat `"0"` as proof that nothing was spent.